Users of an agent may see almost no messages for a long stretch while tool calls keep running, or see work begin with no opening statement of intent. Both patterns are possible with Claude Fable 5.2. Long runs of tool calls on this model can pass with little user-facing text, and the first call might come unannounced. A product that shows progress through the model's own words should check for this when it brings existing prompts to Claude Fable 5.2.